If a caching fix and a model swap land in the same edit, a shift in Claude API cost per task can't be traced to either one. Splitting the work so that every lever (one cost-reduction technique) has its own diff solves the attribution problem. The numbering then follows the order of application, starting with free wins that leave output quality untouched, moving to effort and budgets, and ending with the model. This is the format of the "Proposed changes" part of a `/claude-api cost-optimize` report.